**Preset CLI Skills: an overview of the plugin**

Preset CLI Skills is a plugin listed in the Claude marketplace. Its subject is a command-line interface, or CLI, meaning a tool that is run by typing commands in a shell or by calling those commands from a script. The tool in question is named `sup`, and the plugin supplies Preset CLI skills for workflows that `sup` drives.

The listing names three kinds of workflow, and it qualifies them with the word "explicit": shell work, scripting, and CI/CD. CI/CD stands for continuous integration and continuous delivery or deployment, the automated pipelines that build, test and release software. In each of the three, `sup` is what drives the work.

Two names are involved, and they differ. The CLI itself is called `sup`. The package that distributes it on PyPI, the Python Package Index, is called `superset-sup`. Someone looking for the tool on PyPI therefore looks under the longer name.

The plugin's scope also has stated limits. According to its listing, Preset CLI Skills is to be used only for CLI workflows. The listing rules out two other cases by name. One is MCP-only work, meaning work done solely through MCP, the Model Context Protocol. The other is using the plugin as a substitute for direct API calls when the user wants HTTP/SDK code.